**Data lineage: tracing reported numbers back to their origin**

A reviewer looking at an eval hill-climbing run (`/claude-api hillclimb`, the loop that changes a Claude-powered app and reruns a fixed eval each round) may ask where a given figure came from. Each of these trails ends in `results.jsonl`, the file with one row per case and rep, where the runner records only raw data such as `grade`, `model` and `usage`.

**`$/run` and `spend` in the status table.** Both are built from per-row `cost_usd`. When the full viewer is on disk, it derives that value. Without it, `cost_usd` is computed for each row at reporting time from current model prices, counting cache writes at 1.25× the input rate. Rates can also be supplied in `_state.json`, the loop's state file:

```json
"prices": {"my-custom-model": {"in": 2.0, "out": 8.0}}
```

**`cost_usd` itself.** It is the row's `model` × `usage`. A row that also has `judge_model` and `judge_usage` adds their product. Because `model` is recorded from the response and not from config, swapping models doesn't leave an outdated rate in the calculation.

**Aggregate stats for a variant.** The report builder recomputes them from that variant's `results.jsonl`.

**A cell in `trajectory/scores.tsv`.** Read the row for the case and the column for the round, and the cell holds that case's mean on the primary metric. The report builder produces the grid from the `results.jsonl` files, and its full and lite versions do so identically. The runner never writes this file, so there is no second copy of the scores that could fall out of step.